A payments team has house rules for describing its interfaces, already packaged in its Claude Code plugin. Their developer-relations lead wants a documentation command that draws on those rules instead of restating them.

The packaged rules are a plugin skill, which provides specialized domain knowledge. The command-development reference in Anthropic's plugin-dev plugin says a plugin command can reference a skill by mentioning it by name, which hints that Claude should invoke it. The skill must be defined in the plugin's `skills/` directory. In the reference's example the skill is api-docs-standards, and `@$1` is the file given as the first argument:

```markdown
---
description: API documentation with best practices
argument-hint: [api-file]
---

Document the API in @$1 following our API documentation standards.

Use the api-docs-standards skill to ensure documentation includes:
- Endpoint descriptions
- Parameter specifications
- Response formats
- Error codes
- Usage examples
```